**Q: What can I tune on Claude API tool clearing, and what are the defaults?**

Tool clearing (`clear_tool_uses_20250919`, beta header `context-management-2025-06-27`), the feature that replaces old tool results with placeholders, has five configurable options as of March 2026:

- `trigger`: the token threshold at which the server clears, default 100K tokens
- `keep`: default 3 tool uses
- `clear_at_least`
- `exclude_tools`
- `clear_tool_inputs`

The 100K default belongs to clearing only. Compaction (`compact_20260112`), which summarizes the whole conversation, also has an option named `trigger`, but there the default is 150K tokens. Test a clearing configuration against your own workload's tool-use pattern.